A stamp auction house validates every response against a strict schema that demands a label and an array of model names. One row of its Claude limits is rejected each time, and it happens to be the row that matters for queuing thousands of lot descriptions.

That row is the group for the Message Batches API, which the Rate Limits API returns from `/v1/organizations/rate_limits` alongside the model groups. An example response shows its shape:

```json
{
  "id": "rlt_01EyY8kq14eviKJPgepbgBH4",
  "type": "rate_limit",
  "group": { "type": "batch", "id": "rlg_01Wn3pBz6kCg9vHtQ7mLxD5a" },
  "models": null,
  "limits": [{ "type": "enqueued_batch_requests", "value": 500000 }]
}
```

Only `model_group` entries have `display_name` and a populated `models` list. The schema should therefore make `display_name` optional, allow `models` to be `null`, and accept `enqueued_batch_requests` as a limiter type. The 500000 is an example value; the real one comes from a call with Admin API credentials.